Browser use on Claude Platform carries two risks that follow from working on the live web. Claude reads real webpages through a browser that the developer's application runs, so anything a page supplies counts as untrusted input. Claude also acts on those pages, and what it does there can have real effects. Developers should review the tool's security considerations before deploying an application that includes `browser_toolset_20260801`.